**Prompt review: a system prompt for an autonomous Claude Fable 5.1 agent**

A teammate submitted this draft for an agent that repairs build pipelines with nobody watching:

```text
Ask before each step. Fix anything else you notice. If an error looks familiar, apply the usual fix right away.
```

**"Ask before each step."** This stalls an unattended run. Anthropic's autonomy block, a system prompt passage for Claude Fable 5.1, lets reversible actions that follow from the request proceed and reserves stops for destructive actions and real scope changes. If our product needs particular approvals, we list them in a sentence placed after the block's opening statement that the user isn't watching.

**"Fix anything else you notice."** This widens the job. Anthropic's companion block, titled "Delivering work", treats the request or the approved plan as the scope, which must not be quietly narrowed, widened, or swapped. Extra cleanup, documentation, or edits to files that the task didn't require become suggestions at the end. Actions that are risky, destructive, or clearly beyond the request still wait for the user's go-ahead. The model checks in about ambiguity only when the possible readings would produce materially different work.

**"Apply the usual fix right away."** Replace this with the autonomy block's safeguard:

```text
Before running a command that changes system state (such as restarts, deletes, or config edits), check that the evidence actually supports that specific action. A signal that pattern-matches to a known failure may have a different cause.
```

**Missing: blocked work.** The draft is silent about partial blockage. "Delivering work" tells the model to complete every unblocked part and report precisely what was left out and why. For a mid-task question, independent work comes first, followed by a stated assumption, or by a question when guessing wrong would be unsafe or ruin the work.